**There are so many methods in Zoom's web video SDK. Is there a short mental model for where to find things?**

The partner-built Zoom plugin in Anthropic's knowledge-work-plugins repository condenses the Zoom Video SDK for Web into four points in its navigation guide:

1. Start at `ZoomVideo.createClient()`, which returns the client, a `VideoClient` singleton.
2. Get the stream, the object returned by `client.getMediaStream()`, only after joining the session.
3. Use `stream.` methods for media, such as `stream.startVideo()` or `stream.muteAudio()`, and `client.getXXXClient()` for features, where `XXX` stands for the feature name, as in `client.getChatClient()` or `client.getRecordingClient()`.
4. Subscribe to events with `client.on()`.

The order in the second point matters, because the stream is undefined before the join:

```javascript
await client.join(...);
const stream = client.getMediaStream();
```